**Q: Do I put my Anthropic API key in the Authorization header when I read a vault credential through Google Cloud's Anthropic managed setup?**

Anthropic's sample request for Google Cloud (Anthropic managed) uses a Google access token instead. It is still a bearer token, but `gcloud` prints it from your application default credentials. Here is the beta Retrieve a Credential call:

```bash
curl https://claude.googleapis.com/v1/projects/$ANTHROPIC_GOOGLE_CLOUD_PROJECT/locations/global/workspaces/$ANTHROPIC_GOOGLE_CLOUD_WORKSPACE_ID/invoke/v1/vaults/$VAULT_ID/credentials/$CREDENTIAL_ID \
    -H 'anthropic-version: 2026-10-21' \
    -H 'anthropic-beta: managed-agents-2026-04-01' \
    -H "Authorization: Bearer $(gcloud auth application-default print-access-token)"
```

The shell runs `gcloud auth application-default print-access-token` and inserts the result after `Bearer`. The other two headers, `anthropic-version: 2026-10-21` and `anthropic-beta: managed-agents-2026-04-01`, are the same ones used in the sample request to `api.anthropic.com`.